**Q: Does it matter when I set up OpenTelemetry in my Java app? I was going to make a few Claude calls at startup and wire up tracing afterwards.**

Order matters. With the Anthropic Java SDK, you register the OpenTelemetry tracer provider before the first call that should be traced. The tracer provider is the OpenTelemetry object that holds your span processors and exporters, such as one that prints spans to the console.

If you want those startup calls traced, move the registration ahead of them. A working sequence is to build the `SdkTracerProvider`, register it with `OpenTelemetrySdk.builder()` and `buildAndRegisterGlobal()`, create the client with `AnthropicOkHttpClient.fromEnv()`, and then make your Claude API calls.